**Q: Which leftovers on a Slack channel actually stop the Claude Tag API from removing it? I've heard skills and plugins do.**

Skills and plugins don't, and neither do channel managers. What can stop you is certain settings that an organization owner manages in claude.ai; a restricted runner pool is one example. With one of those in place, the Claude Tag API (beta, for Claude Enterprise organizations only) removes nothing and returns `400` without an `error_code`. This applies to every organization, and turning Claude off doesn't change it. Ask an organization owner to remove the channel in claude.ai. Note that a group direct message also produces a `400` with no `error_code`; that one you skip.